Standing in a hardware store, a home renovator is looking at a product label he does not understand. He also has a diagram saved on his Android phone that he would like help reading. Typing out a description of either would be slow. The Claude Android app, announced by Anthropic on July 16, 2024, includes vision capabilities, meaning Claude can analyze images. According to Anthropic, users have two ways to supply them: take a new picture, or upload a file. Either way, the app offers real-time image analysis. The renovator can photograph the label on the spot and upload the saved diagram, then ask Claude about each one.